Fifty rows is the page size Claude uses when collecting per-wallet cost basis results from TRES Finance. An organization whose `totalCount` is above 50 needs more than one request, so after starting at `offset` 0 Claude raises the offset by 50 each time until nothing is left. The second request, for instance, carries:

```json
{"limit": 50, "offset": 50}
```

This pagination rule comes from the tres-cost-basis skill and applies to the `assetBalance` query.